**How far can I trust the name, type, and size in an Inference hooks file frame?**

Treat each with care. File frames describe uploads to your AI security server under file checks (beta, Claude Enterprise, **Check files** on).

- `file.file_name` is whatever the caller supplied, or a replacement set by the upload route. Long names may be shortened, usually with the extension preserved, so the characters right before the extension aren't dependable.
- `file.media_type` is best effort. Anthropic derives it from the bytes when it can and otherwise uses the caller's claimed type. With neither available, you get `application/octet-stream`.
- `file.size_bytes` is an integer or `null`. The number may have been reported by the caller, and it is `null` if Anthropic doesn't know the size when sending the frame.